Claude Tag's spend limit is a monthly cap that an organization sets on how much of its usage balance Claude Tag can use. That balance is where the charges go when Claude works in Slack channels and group DMs. Individual seats are not billed for this work, which means a Slack user can work with Claude in a channel without holding a Claude seat.